A donation started through a nonprofit's own Fundraise Up checkout is the last of three things an AI assistant does after a user describes a cause or gives an organization's name. Before that, the assistant locates the nonprofit and shows which of its campaigns are active. This sequence is how the Claude marketplace listing describes the plugin Fundraise Up for Donors.